**Reading a skill file that the entry never listed**

If a skill's `SKILL.md` is loaded in the model's context and a read targets a file inside the skill that the held entry does not list, an MCP host must handle it as failed verification, just as if a file's SHA-256 digest had not matched. The reasoning is that the entry's file list is complete, so an extra file means the skill has changed. SEP-2640, the Model Context Protocol Skills Extension proposal created 2026-04-23 (status Final), states this as a MUST: while acting on a skill, only URIs in the entry's `resources` are valid read targets.